**Finding the origin of an image in a deployment's initial user message**

A Claude Managed Agents deployment can send a user message containing an image to each session right after that session is created. The schema has three attributes for the image's origin: `base64` for Base64-encoded data, `file` for a previously uploaded file, and `url` for an address to fetch. Anthropic's Terraform provider (public beta) reports them read-only through the `anthropic_beta_deployments` data source, grouped under the image's `source` block:

```
items.initial_events.user_message.content.image.source.base64
items.initial_events.user_message.content.image.source.file
items.initial_events.user_message.content.image.source.url
```